**Worked example: reading the INC-2018 thread in anthropics/oncall-kit**

The GitHub repository anthropics/oncall-kit holds the On-Call Kit, a reference implementation for putting Claude in a team's incident channel. Among its files are invented incident threads that serve as test fixtures, meaning sample data kept for testing. They sit under `test-fixtures/corpus/threads/`. One of them, `INC-2018.md`, carries this heading:

```
# INC-2018 — 2026-06-09 (FICTIONAL — test fixture)
```

The label says that the incident never happened. The file imitates a channel thread, and its messages move through five stages.

1. **Alert.** At 08:38 on 2026-06-09, `alerts-bot` announces that `mq-depth` is firing and points readers to #ci-alerts. A responder named Priya Shah replies "on it."
2. **Investigation.** Priya Shah names the `mq.depth` panel and the coordinator logs, along with this search:

   ```
   grep 'lease\|lock' coordinator.log
   ```

   A further message reports checking the releases feed to see whether a deploy touched the coordinator in the window.
3. **Root cause.** The finding is one line: "slow drain overnight; capacity dip."
4. **Fix.** The entry reads "noted; auto-recovered."
5. **Resolution.** A last message, marked `+12m`, says "metrics back to baseline. resolving."

Apart from the bot's opening alert, every message comes from the one responder, and Claude does not post in this thread. Each message is a single line, so the whole incident fits into seven of them. The file begins with comments giving a 2026 Anthropic PBC copyright notice and the Apache-2.0 license identifier.